The operator of a laundromat franchise keeps her helper's settings in a sticky note: which model, what instructions, which abilities. She would like one stored definition with an identifier that her code can point to.

Claude Managed Agents (beta) calls that definition an agent. In the Python SDK, `client.beta.agents.create` takes a `name`, a `model`, the system prompt as `system`, and the available tools as `tools`:

```python
from anthropic import Anthropic

client = Anthropic()

agent = client.beta.agents.create(
    name="Machine Usage Helper",
    model="claude-opus-5-6",
    system="You write short, well-documented scripts that summarize machine usage.",
    tools=[{"type": "agent_toolset_20260401"}],
)

print(f"Agent ID: {agent.id}, version: {agent.version}")
```

The `agent_toolset_20260401` entry enables the prebuilt tools, such as bash and file operations. The returned agent carries both an `id` and a `version`. To run a task, she passes `agent=agent.id` when creating a session, which is a running instance of the agent.